**I keep seeing the phrase "design agent" around Canva and Claude. What is Canva's connector actually supposed to be, in the listing's own terms?**

The phrase comes from the Canva connector's listing in the Claude marketplace. According to that listing, the connector lets users browse, summarize, autofill and generate new Canva designs directly from Claude. It invites users to make Canva a native part of their AI workflow and describes the result as "an AI-powered design agent that helps you create polished visuals faster, with less friction." The wording about speed and friction is the listing's own description of the product. The four concrete activities that it names are browsing designs, summarizing them, autofilling them and generating new ones.